`discover` is an optional field in an `mcp_servers` entry, the JSON that lists a remote MCP server for the Claude Office add-ins (Excel, PowerPoint, Word, Outlook) on a third-party platform. It sets whether users sign in to the server with OAuth. The default depends on the rest of the entry: `false` when the entry has `headers`, and `true` when it doesn't. The entry below has no `headers`, so `discover` defaults to `true`.

```json
{ "url": "https://mcp.example.com/mcp", "label": "Research" }
```